**Q: Does archiving an agent in Claude Managed Agents give anything back, or do I need a second request to learn when it happened? I'm on PHP.**

One call is enough. `$client->beta->agents->archive()` takes the agent ID, archives that agent and returns the archived agent, which carries the archive time in `archivedAt`:

```php
$archived = $client->beta->agents->archive($agent->id);
$when = $archived->archivedAt->format(DateTimeInterface::ATOM);
echo "Archived at: {$when}\n";
```

Capture the return value instead of discarding it. Its `archivedAt` property has a `format()` method, and passing `DateTimeInterface::ATOM` produces a timestamp string that you can print or store. The agent ID goes in as the first positional argument.